While debugging a contract-review tool on a Model Context Protocol (MCP) server, Noor sees questions to the user both before and after the work moves to the background. She keeps all of them in one table and cannot tell when the early entries are finished with.

The MCP Tasks Extension (SEP-2663, created 2026-04-27) defines two phases with separate state. The multi round-trip request (MRTR) phase, where the server gathers input synchronously, ends when the server returns any `resultType` other than `"input_required"`. At that moment its `inputRequests` keys, which label the server's requests for input, are consumed. The task phase begins with `CreateTaskResult`, the hand-off to asynchronous execution, and maintains its own `inputRequests` keys independently.

Noor splits her table in two and closes the first when the MRTR phase ends. SEP-2663 is preserved as a Final historical record, not the current specification.